**Briefing: fast growers, cyclical businesses and the notes that support them**

*Subject:* guidance in the dcf-model skill of Anthropic's anthropics/financial-services repository, which Claude uses to build discounted cash flow (DCF) valuations in Excel.

*High-growth technology companies.* The skill extends the forecast to 7-10 years and starts growth higher, at 20-30%. Margins are expected to expand significantly over time. The discount rate, the weighted average cost of capital (WACC), is set higher at 12-15%. Unit economics are also modeled, with users and ARPU (average revenue per user) given as examples.

*Cyclical companies.* Here the advice is to carry the model through the economic cycle and to normalize margins at their mid-cycle level. Both trough and peak scenarios should be considered, and beta should be adjusted for cyclicality.

*What gets written down.* The skill's four documentation practices apply to any DCF model, and these two cases show where they come into use:

- **Assumptions with reasoning.** A 25% opening growth rate or a 13% WACC is a key input, so the reasoning behind it is recorded.
- **Citations.** The model notes where each data point came from, including user counts or the historical margins behind a mid-cycle figure.
- **Methodology.** Any non-standard approach is described for the reader.
- **Uncertainties.** Areas with limited visibility are flagged, which could include the later years of a ten-year forecast.

*Limits.* The repository's README states that nothing in it constitutes investment, legal, tax, or accounting advice, and that users are responsible for verifying outputs.